# Worked example: switching an agent's model and recording the change

A developer runs an agent in Claude Managed Agents (beta) and wants two things from one call: set its model to `claude-opus-5-5`, and tidy its metadata by adding a `stage` key and dropping a key named `foo`.

Update Agent handles both:

```bash
curl https://api.anthropic.com/v1/agents/$AGENT_ID \
    -H 'Content-Type: application/json' \
    -H 'anthropic-version: 2026-10-21' \
    -H 'anthropic-beta: managed-agents-2026-04-01' \
    -H "Authorization: Bearer $ANTHROPIC_API_KEY" \
    -d '{
          "model": "claude-opus-5-5",
          "metadata": {"stage": "review", "foo": null}
        }'
```

The optional `anthropic-workspace-id` header is not used here, although the endpoint accepts it.

A model string is enough for the first goal. Had the developer needed additional configuration control, the same parameter would accept a `model_config` object. Omitting `model` would have kept the existing model, and clearing it is not possible.

The second goal relies on `metadata` being a patch. The string value upserts `stage`, the null value deletes `foo`, and keys that are not named stay in place. The result has to fit the stored limits, which are 16 keys of at most 64 characters with values of at most 512 characters.

To confirm the result, the developer reads the 200 response, which is the agent object. Its `model` field is an object whose `id` names the model, and `metadata` shows the stored keys. Alongside them are `id` (such as `agent_011CZkYpogX7uDKUyvBTophP`), `type: "agent"`, `version`, `name`, `description`, `system`, `tools`, `skills`, `mcp_servers`, `multiagent`, `execution_identity`, `created_at`, `updated_at` and `archived_at`.